**Failed tool calls in MCP Inspector CLI shell chains**

When a tool reports failure with `isError: true`, the MCP Inspector CLI prints the payload for inspection but does not treat the `tools/call` run as a success, so a command joined with `&&` never runs after it. The exit code is `5` and the stderr envelope names it `tool_is_error`. Other rejections by the server share that number: asking for a tool that isn't found gives `tool_not_found`, and a JSON-RPC error, for example for an unknown prompt or a method the server lacks, gives `server_error`.